The component named bolta, written in lowercase, belongs to the Bolta for Social Media plugin in the Claude marketplace and is for running social media in Bolta. Its listing describes drafting posts in the user's voice, deciding what waits for the user's yes, posting weekly with Bolta routines, running 1-4 week campaigns for a launch or sale, answering comments, and setting up voice.